**Q: I've run supplier quality for years. When we're sure the vendor's material caused the defect, I assume the flag from Claude for Manufacturing can skip the counter-evidence. Right?**

No. The root-cause-capa skill in Claude for Manufacturing emits a supplier-caused flag when its leading candidate root cause points at purchased material, and the contract for that flag, `shared/contracts/supplier-caused-flag.md`, requires two fields however confident the determination is: `evidence_against` and `competing_candidates`. A strong case against a vendor still travels with the evidence that cuts the other way and with the other explanations that were in the running. The stated purpose is that a supplier is never accused on half the picture. This matches the rest of the skill, whose output is ranked candidates with supporting and contradicting evidence and never a single unqualified verdict.